**`c`, `r`, `s` and `S` in Claude Code's vim NORMAL mode**

The change and substitute commands in Claude Code's vim editor mode run from NORMAL mode. `cc` changes the line and `C` changes to the end of the line. `cw`, `ce` and `cb` change a word, to the end of a word, and back. `r{char}` replaces the character under the cursor with `{char}`. `s` deletes the character under the cursor and enters INSERT mode, and `S` clears the line and enters INSERT mode. Vim editing is enabled via `/config` → Editor mode.